A finance controller, Daniel, notices that marketing, sales, and engineering all ask Claude for help in Slack channels. He wants to know whose budget pays for those requests and how to keep the total from running away.

Those requests go through Claude Tag, available on Team and Enterprise plans. Channel work is billed by usage to the organization, not to the person who typed `@Claude`, and adding Claude to Slack brings no per-seat charge. The cost draws from the usage balance, an amount in the organization's billing currency that an Owner funds. An Owner also sets a spend limit, which caps how much of that balance Claude Tag can use in each billing period. Daniel can ask the Owner to set that limit, and the per-channel breakdown is on the usage page in admin settings.